**Q: I heard the comps-analysis skill aims for about ten columns in a comps table. True?**

True. The comps-analysis skill in the market-researcher plugin of Anthropic's financial-services repository calls this the "5-10 Rule". A comparable company analysis gets 5 operating metrics, which are Revenue, Growth and 2-3 margin or efficiency metrics. It also gets 5 valuation metrics, which are Market Cap, EV (Enterprise Value) and 3 multiples. That makes 10 columns in total, which the skill describes as "Enough to tell the story, not so many you lose the thread". It adds a warning about the upper end: "If you have more than 15 metrics, you're probably including noise. Edit ruthlessly."